Over a month of manual work is what one project to update Rakuten's massive monorepo would typically take, according to Anthropic's customer case study on the company. To handle it, Machine Learning Engineer Kenta Naruse was building a system that splits complex tasks across 24 Claude Code sessions running in parallel, each covering different aspects of the update. The case study calls this system an "ambient agent."